A sequencing facility manager receives three projects in one week. The first measured RNA and proteins together, the second measured RNA along with chromatin accessibility, and the third measured chromatin accessibility alone. He needs to recommend an analysis model for each. The scvi-tools skill in Anthropic's bio-research plugin sorts these cases in the multi-modal branch of its quick decision tree.

For CITE-seq, which combines RNA and protein, the tree points to totalVI, with steps in `references/citeseq_totalvi.md`. The skill lists multi-modal integration and protein denoising as its uses. For multiome data, which combines RNA and ATAC, the choice is MultiVI, a model for joint modality analysis covered in `references/multiome_multivi.md`. When only scATAC-seq data exist, the tree names PeakVI for chromatin accessibility analysis, described in `references/atac_peakvi.md`.